**A 1.5-hour introduction to building with Claude**

With roughly an hour and a half available, a developer who has never called Anthropic's API can take a course that begins at that first call and works toward making Claude part of a product. The material is divided into 13 lessons, and there is a single quiz. On Claude Academy this course is titled Claude Platform 101, and it appears first among the recommended starting courses for Claude Platform.